# Support thread: "Can my script switch off tracing before a big batch?"

**Developer:** We export Claude API traces to an OpenTelemetry collector through a telemetry destination. Tonight we submit a very large Message Batch. My plan is to disable the destination with our Admin API key, run the batch, and turn the destination back on.

**Support:** That key can't do it. On December 9, 2026, API keys from the Claude Console, Admin API keys included, were limited to viewing and testing telemetry destinations. Adding, changing, disabling or deleting one has three routes: the Console, an admin sign-in to the `ant` CLI, or a service account's `org:admin` token. With a sign-in or a token, clear the key variable first:

```bash
unset ANTHROPIC_API_KEY
```

**Developer:** Is my worry about the batch justified at all?

**Support:** Yes. The December 10, 2026 release notes reported that the API emits `anthropic.messages.create` spans for a batch's requests when it processes them, and that a large batch can send many spans. If your destination is set to Full content, the setting that exports prompts and replies, those spans contain the prompts and replies of the batch's requests.

**Developer:** So I need the service account token.

**Support:** Not for this goal. The same notes gave a switch for a single batch: send the batch's create request with a `traceparent` header whose sampled flag is off. That turns off these spans for that batch, and you never have to edit the destination.

**Developer:** Then the header goes on the create call, and our credentials stay as they are.